**Worked example: finding an AWS home for Claude Opus 5.6 at medium effort**

A developer calls Claude Opus 5.6 on the Claude API from Python. The effort parameter, which sets how many tokens Claude spends on a response, is `medium`:

```python
client = anthropic.Anthropic()

response = client.messages.create(
    model="claude-opus-5-6",
    max_tokens=4096,
    messages=[{"role": "user", "content": "Compare two queue designs"}],
    output_config={"effort": "medium"},
)
```

The team wants the same model and the same Messages API setting on an AWS platform. Three candidates need checking.

*Amazon Bedrock.* Its Messages API offers effort for eleven models: Claude Fable 5.1 and 5, Claude Mythos 5.1 and 5, Claude Opus 5.5, 5, 4.8 and 4.7, Claude Sonnet 5.5 and 5, and Claude Haiku 5.5. Claude Opus 5.6 is absent. It belongs to a group that Amazon Bedrock lists for effort under Managed Agents alone, together with Claude Fable 5.2, Claude Mythos 5.2, Claude Opus 4.6, Claude Opus 4.5, Claude Sonnet 5.6 and Claude Sonnet 4.6. Claude Mythos 5 is the opposite case, listed for the Messages API and not for Managed Agents.

*Amazon Bedrock (bedrock-runtime).* Effort is listed here for the Messages API only, across seventeen models: Claude Fable 5.2, 5.1 and 5, Claude Mythos 5.2 and 5.1, Claude Opus 5.6, 5.5, 5, 4.8, 4.7, 4.6 and 4.5, Claude Sonnet 5.6, 5.5, 5 and 4.6, and Claude Haiku 5.5. Claude Opus 5.6 qualifies.

*Claude Platform on AWS.* One list of fifteen models serves both the Messages API and Managed Agents: Claude Fable 5.2, 5.1 and 5, Claude Opus 5.6, 5.5, 5, 4.8, 4.7, 4.6 and 4.5, Claude Sonnet 5.6, 5.5, 5 and 4.6, and Claude Haiku 5.5. It contains no Claude Mythos model, but it does contain Claude Opus 5.6.

Two candidates pass: Amazon Bedrock (bedrock-runtime) and Claude Platform on AWS. Of those two, only Claude Platform on AWS also lists effort for Claude Opus 5.6 through Managed Agents.